**My Managed Agents vault credential has `*.example.com` in `allowed_hosts`. The secret works for `api.example.com` but isn't substituted on calls to `example.com`. Bug?**

That is how the matching is defined. In the Claude API's Managed Agents beta, an `environment_variable` credential with `limited` networking has its secret substituted only on requests to hosts in `allowed_hosts`. An ordinary entry matches the request host exactly. A wildcard entry such as `*.example.com` matches any subdomain of `example.com`, but it doesn't match `example.com` itself.

To cover the bare domain as well as its subdomains, list both:

```json
"networking": {
  "type": "limited",
  "allowed_hosts": ["example.com", "*.example.com"]
}
```

Exact matching also applies in the other direction, so an entry of `example.com` alone doesn't match `api.example.com`.